**`client` and `quiet_client`: two Anthropic Ruby SDK instances**

`client` and `quiet_client` below are both instances of `Anthropic::Client`, and they differ only in the `open_telemetry:` argument given to the constructor. The first receives a hash that configures OpenTelemetry tracing with a tracer provider and a content mode. The second receives `false`, which turns tracing off for that client. Both can exist in the same Ruby application at once.

```ruby
client = Anthropic::Client.new(open_telemetry: {tracer_provider: OpenTelemetry.tracer_provider, traces: {content_mode: :content}})
quiet_client = Anthropic::Client.new(open_telemetry: false)
```